# How to Move a Claude Enterprise Organization to SCIM with Group Mappings

These steps apply to the Claude Enterprise plan, with an identity provider (IdP) connected through the WorkOS integration. A group mapping is a setting that lets SCIM groups from the IdP determine members' roles and seat tiers.

1. **Compare your membership with the IdP directory.** Confirm that every existing member appears in the directory before you change anything.
2. **Change the provisioning mode to SCIM.** A manual sync starts immediately. It removes any member who is missing from the IdP directory and adds any member who is listed in it.
3. **Wait for the initial resync to finish.** You need it complete before you configure group mappings. A manual sync rescans WorkOS for the full list of members and groups and takes roughly one minute per 100 members, so allow about 10 minutes for 1,000 members.
4. **Assign every group before you save.** Any member left out of a role group mapping is removed from the organization. If you enable seat tier mapping, any member left out of a seat tier group mapping is removed as well.
5. **Read the preview.** Saving a mapping change brings up a preview in the admin console before anything applies. It shows how many members will be added, removed or modified, and how recent the directory data is. Cancel if the numbers surprise you, then check the IdP directory and the group mappings.
6. **Confirm.** Enabling group mappings updates the full list of members and groups. From then on, the mapping enforces roles and seat tiers for new and existing members, and you can't override them manually.